Reading an uploaded CSV starts with finding the expected columns, though their names vary by export. In a Stripe file, Claude looks for `Description`, `Amount`, `Created date` and `Status`. A PayPal file is checked for `Name`, `Type`, `Amount`, `Date` and `Transaction ID`. For a profit and loss report (P&L), the columns sought are `Description`, `Amount` and `Type`, where `Type` is Income or Expense. These lists belong to the CSV fallback of tax-season-organizer, a skill in Anthropic's small-business plugin.